A Claude Console organization that has turned to fast mode for some requests may want to know how that usage compares with standard usage. The legacy Usage and Cost API labels usage as `standard` or `fast` on `/v1/organizations/usage_report/messages`, under a dimension called `speed`. The first line shows both speeds per model, and the second keeps fast mode only:

```text
group_by[]=speed&group_by[]=model
speeds[]=fast
```

Grouping uses the singular `speed`, while the filter parameter is the plural `speeds[]`. The Usage and Cost Analytics API, in beta, is the recommended API for new integrations on Claude Platform.